The Anthropic SDK for Rust has a security policy, SECURITY.md in the anthropics/anthropic-sdk-rust repository, that states how Anthropic responds to a vulnerability report. Its commitment reads: "We will acknowledge your report and work with you on a timeline for a fix and disclosure." The timeline therefore covers both the fix and the disclosure.